`user_id` in the Compliance API is a stable, opaque identifier for a user account. Its value is consistent across every Compliance API endpoint and activity payload, and it stays the same when the user's email or display name changes. Those properties make it the primary key for joining compliance data with events in a security information and event management (SIEM) system, in preference to `email_address`.